**Q: To keep our workspace count low, could two small customers take turns using one linked workspace and profile?**

No. With Enterprise Frontier Safeguards (EFS) on Claude Platform, a linked workspace belongs to exactly one customer. The link is made at creation, either by setting `user_profile_id` in the Admin API request or by selecting **Use this workspace exclusively for one of your customers** after following **Create workspace** in the Claude Console. You can't change or remove that customer afterward. If a second customer used the same workspace and user profile, their safety data would go to the first customer's bucket and key. Give the second customer a separate user profile and a separate workspace.